Bare `office_agents`, with nothing after it, is an ambiguous `product_surface` value in Compliance API session responses, where `product_surface` identifies the product. It does not say which app the session came from. The origin may be Claude for Microsoft 365 (the add-ins for Excel, PowerPoint, Word, and Outlook) or the Claude add-ins for Google Docs, Google Sheets, and Google Slides, whose coverage is in beta. Session endpoints serve Claude Enterprise organizations only.